**`--permission-prompt-tool` and `canUseTool` for critical-path removals**

`--permission-prompt-tool` and the `canUseTool` callback decide, by default, a critical-path removal (a dangerous delete such as `rm -rf ~`) when a Claude Code `-p` run or an Agent SDK session is in `bypassPermissions` mode. The terminal's prompt isn't shown there, so your tool or callback makes the call. If you supplied neither one, or the run uses `--permission-prompts none`, Claude Code denies the removal unless a `PermissionRequest` hook allows it.